# Blameless review: an `ant` CLI admin profile that stayed active

*An illustrative scenario on Claude Platform.*

**What happened.** An engineer needed to inspect Workload Identity Federation (WIF) service accounts through the Admin API. Those endpoints accept an OAuth bearer token with the `org:admin` scope, available only to users and service accounts with the admin role. With the latest `ant` CLI, she opened a shell reserved for administration and ran:

```bash
unset ANTHROPIC_API_KEY

ant auth login --profile admin --admin
export ANTHROPIC_AUTH_TOKEN=$(ant auth print-credentials \
  --profile admin --access-token)
```

She finished, closed the shell, and kept working in another terminal. The `ant` commands there could now run as an admin.

**Why.** The `--admin` flag adds `org:admin` to the scopes that a sign-in already requests, so the session can change things across the organization and not just in one workspace. The login also makes `admin` the CLI's active profile, and other shells share that setting. Any client in them that relies on the active profile can act as an admin until someone switches back. A workspace binding offers no containment, because the WIF endpoints ignore it.

**What went right.** Sign-in and requests happened in the same dedicated shell, where the SDK and CLI send the exported token on every call regardless of the active profile. Unsetting `ANTHROPIC_API_KEY` was necessary: while it is set, the key is used and the token is not.

**What changes.**

1. Run `ant profile list` before signing in, and note the profile marked with an asterisk, which is the active one.
2. End admin work with the cleanup steps, which undo what the sign-in changed, the active profile included.